**Matching Claude connector usage to spend-limit groups**

*We already store group IDs from the spend-limits API. Can I line up connector usage against them, or do I need a translation table?*

You can match them directly. Get Connector Usage (`GET /v1/organizations/analytics/connectors`, beta) returns `rbac_group_id`, the tagged identifier of a role-based access control (RBAC) group in the form `rbac_group_...`, with the same spelling that the spend-limits API uses. The field is present only when the request grouped by `rbac_group_id`:

```bash
curl -G https://api.anthropic.com/v1/organizations/analytics/connectors \
    -d 'group_by[]=rbac_group_id' \
    -H 'anthropic-version: 2026-10-21' \
    -H "Authorization: Bearer $ANTHROPIC_API_KEY"
```

Your organization must be on a Claude Enterprise plan, and the key must have the `read:analytics` scope.